Checking an exported spreadsheet of evidence, an associate notices that a few quotations begin with a stray apostrophe that is not in the transcript, and he asks whether the export is corrupted.

The mark is deliberate. The cell-safety rule of the `/claim-chart` skill, in the Litigation Counsel plugin of Anthropic's claude-for-legal repository, tells Claude to check the first character before writing any cell value. If it is `=`, `+`, `-`, `@`, tab (`\t`) or carriage return (`\r`), Claude is to prepend a single apostrophe (`'`), which neutralizes formula interpretation in Excel and Sheets. For example:

```
=HYPERLINK(...)   becomes   '=HYPERLINK(...)
```

The rule applies to CSV, XLSX and Sheets outputs. The skill also says to log the affected cells, so the associate can see which quotes were neutralized.